**Q: We run every coding task at `high` effort because failures hurt. Our tests tell us which ones fail. Is there a cheaper way to keep the pass rate?**

Yes: start at a lower effort level and re-run only the failures at higher effort. In Anthropic's tests this cost about 40% less than running everything at `high`, with the same pass rate or slightly better. The price is a second attempt on the tasks that fail.

Lowering effort on the Claude API without that retry is a real tradeoff of quality for cost and speed. On long coding tasks, `medium` cost roughly 30% to 52% less than `high`, and `low` about two thirds less. Scores were up to 34 points lower depending on the task and model, though one research agent lost just 3.3 points.